The payer in Linked billing, a Claude Platform OAuth beta, is chosen one request at a time. For any Claude API request made for a linked customer, your back end can charge the customer's Claude organization or cover the cost itself, and the next request can go the other way. One group of operators has no such choice: if Anthropic has limited your organization to billing customers, it must bill the customer.